What the MCP Inspector advertises can be adjusted server by server in its catalog. To offer a root such as `{ "uri": "file:///Users/me/project", "name": "project" }` through the roots capability, list it in `roots`. To override whether particular extensions are advertised, key them by extension id in `advertisedExtensions`. The elicitation capability defaults to `both` and can instead be `off`, `url` or `form` through `elicitCapability`, with the restriction that the experimental `mcpdo` binary is the sole reader of that field.